**Q: Which exception type should a C# tool throw so that Claude sees my wording for a failure?**

`BetaToolError`. The Claude C# SDK's tool runner (beta) converts it into a `tool_result` with `is_error: true` and the text you passed. Put the external call in a try/catch inside the tool's `Run` delegate:

```csharp
Run = async (toolUse, cancellationToken) =>
{
    try
    {
        return await CallExternalWeatherService(
            toolUse.Input["location"].GetString()!,
            cancellationToken
        );
    }
    catch (HttpRequestException ex)
    {
        throw new BetaToolError($"Weather service unavailable: {ex.Message}");
    }
},
```

The C# runner has no hook for examining a tool result before it is sent, so that catch block is also where logging belongs if you want to see the failure before Claude does.